**Region and policy checks for a customer's EFS bucket**

The region and policy checks for Enterprise Frontier Safeguards (EFS) on Claude Platform come before the customer chooses a region for their own bucket. For Amazon S3, send the customer the supported AWS regions and the check for an AWS organization policy that blocks Anthropic. For Google Cloud Storage, send the supported Cloud Storage regions along with the list of organization policies to check for Cloud Storage.